A rise from 108 merged pull requests in January to 165 in May-June is the measure Anthropic's customer story gives for code contributions reaching production with Claude Code. The story says the higher output let the team get features and fixes out faster. That team belongs to Classmethod, the Japanese cloud integrator.